Family letters, hundreds of them and all transcribed by volunteers, are what a genealogy site wants Claude to summarize. Its developer has been sizing each batch by dividing the character count by a number she made up, and she would like a real figure without running the summary itself.

The Claude API offers token counting for this. Tokens are the units in which input is priced. In the TypeScript SDK (`@anthropic-ai/sdk`), `client.messages.countTokens` reports how many input tokens a request will consume without sending that request. The number is in the `input_tokens` field of the returned object.

```typescript
import Anthropic from "@anthropic-ai/sdk";

const client = new Anthropic();

const countResponse = await client.messages.countTokens({
  model: "claude-opus-5-6",
  messages: [{ role: "user", content: letterBatch }],
  system: "Summarize these family letters.",
});

console.log(countResponse.input_tokens);
```

She can delete the character arithmetic and read `countResponse.input_tokens` for every batch.